To check that a Claude Code mod deferred to Claude Code's own drawing, a test can pick the element that `next(e)` yields and then look for it with `ui.find({ type: 'Text' })`, which finds it provided the site can draw it and the hook did return `next(e)`. The element comes from a stub, a stand-in hook, named `ui.render`. For the band site on v2.1.323 and later, the stub is ignored for your `next(e)` unless the mod's name is the second argument:

```typescript
on('ui.render', { plugin: 'my-mod' }, () => ({ type: 'Text', props: {}, children: ['drawn by Claude Code'] }))
```